SSH sessions in the Code tab of Claude Desktop are available on five plans: Pro, Max, Ultra, Team, and Enterprise. An SSH session runs Claude Code on a remote machine that the user manages. Anthropic named these plans in the claude.com changelog entry that announced the general availability of the feature.